An organization in Claude for Government is a workspace inside an agency's tenant. It holds four things: a set of users, a set of seats, its own spend caps and its own product settings. Sign-in and provisioning are different, because they belong to the tenant. Every organization in the tenant uses the same sign-in and provisioning setup, even though each one keeps separate users, seats, caps and settings.